**instrument-data-to-allotrope as an example skill**

`instrument-data-to-allotrope`, from Anthropic's bio-research plugin, labels itself with the note "This is an Example Skill". It presents itself as a demonstration of how skills can support data engineering tasks, and it names three of them: automating schema transformations, parsing instrument outputs and generating production-ready code. According to the skill, its pattern can be adapted for any data transformation workflow that converts between formats or validates against organizational standards.